Unscoped privilege inheritance occurs when a high-privilege manager agent delegates tasks without applying least-privilege scoping, passing its full access context to a worker agent that should have limited rights. Anthropic's guide "Zero Trust for AI Agents" presents it as a form of identity and privilege abuse. The guide explains that AI agents often operate with elevated privileges or service accounts, which traditional identity systems designed for human users struggle to accommodate, and that this mismatch creates exploitable security gaps.